**Staging sequence for a self-hosted sandbox**

Staging means putting session-specific files into a self-hosted sandbox for Claude Managed Agents (beta), something Anthropic doesn't do for you. It follows a fixed order:

1. Put file references, such as an S3 path or commit SHA, in the session's `metadata`.
2. In the spawn script or `--on-work` handler, retrieve the session with `GET /v1/sessions/{session_id}` and read `metadata`.
3. Stage the files into the working directory before any tool runs.

Step 2 needs a request of its own, because the claimed work item has the session ID and lacks the metadata.